**How to set up the IP Counsel Plugin (`ip-legal`) from Anthropic's claude-for-legal repository**

The plugin learns about a practice through a cold-start interview, a conversation on first use that takes ten to fifteen minutes.

1. **Start the interview.** The same command re-runs it later.

```
/ip-legal:cold-start-interview
```

2. **Name your practice areas.** Early in setup you are asked which IP areas you actually work in: trademark, patent, copyright, trade secret, open source, or all. Questions about areas you don't practice are skipped. Your configuration can hold several areas in parallel, and each skill asks which one applies when that isn't obvious from what you paste.

3. **Describe how the practice runs.** Besides the area mix, the interview covers your jurisdiction footprint, enforcement posture, approval matrix and escalation triggers.

4. **Choose an enforcement posture.** You place yourself on a spectrum of aggressive, measured or conservative for sending assertion letters, and you say who approves sending each type of letter. That posture flips the defaults of three skills: cease-and-desist, takedown and infringement-triage.

5. **Hand over existing documents.** The plugin asks for whatever you have among a portfolio list, brand guidelines, cease-and-desist (C&D) templates, an enforcement playbook and an open source (OSS) policy. It extracts information from them so that you don't have to re-type it.

6. **Maintain the practice profile.** What the interview learns is written to this path:

```
~/.claude/plugins/config/claude-for-legal/ip-legal/CLAUDE.md
```

The file is a plain-English document about your practice, and every other skill in the plugin reads it before doing anything. To change it you edit the document itself, not a config file. It records your own enforcement posture, portfolio and approval matrix in place of a generic set.